A stability clause is a condition in a pre-registered confirm, the fresh eval runs that check the winner of a Claude cost-reduction search against criteria fixed beforehand. A winner can cut cost and still fail this clause. That happened in a measured frontier-hard migration, where the selected configuration drew 11 of 20 at selection and 11, 6 and 11 on three confirm runs. The honest verdict had three parts: "cost cut firm, mean quality comparable within noise, NOISIER than baseline".